**When does the export-control check happen in the alternate-source chain? Right before sending?**

Earlier than that. The `supplier-escape-to-alternate-source` skill in the Claude for Manufacturing plugin treats ITAR or export-controlled data as a "blocking gate before assembly, not before sending." The block therefore applies before the request for quotation (RFQ) package for an alternate supplier is put together. It is distinct from the chain's Gate 2, under which nothing goes outbound until a person releases it. With controlled data, Claude is told to stop ahead of assembly and not wait for that release point.